**We're new to deploying AI at a fund. How does a firm like Balyasny think about safety, and what controls does it really have in place?**

Charlie Flanagan, Chief AI Officer of Balyasny Asset Management, said in September 2026 that the firm treats safety "as a product and operating-model question, not as a one-time model-selection exercise." In practice the firm puts controls around the model instead of assuming that the model itself is the control. He listed these controls:

- approved data boundaries
- least-privilege access
- tool-level permissions
- logging and traceability
- human review for material outputs
- clear escalation paths for edge cases

The firm also tests adversarial and failure scenarios before it broadens access. Among the questions Flanagan considers relevant are what actions the model can take, what must remain human-approved, and how the firm will know when something has gone wrong.